**Can I show users the advisor's guidance token by token as it is written?**

*My executor's text streams nicely and I'd like the advice to do the same.*

That isn't possible, because the advisor sub-inference does not stream. On a streamed Messages API request with the advisor tool (beta), the sequence is:

1. A `server_tool_use` block with `name: "advisor"` announces that the executor, your main model, is calling the advisor.
2. The stream pauses at that block's `content_block_stop`.
3. The complete `advisor_tool_result` arrives in a single `content_block_start` event, with no deltas.
4. Executor output resumes streaming.
5. A `message_delta` event carries the updated `usage.iterations` array, including the advisor's token counts.

Handle the result as one finished block at step 3.